**`disableCORP`**

`disableCORP` is an option of `ZoomMtg.init` in the Client View of the Zoom Meeting SDK Web. According to the Zoom plugin's SharedArrayBuffer guide, it is used for development without the COOP/COEP headers (Cross-Origin-Opener-Policy and Cross-Origin-Embedder-Policy) that make a page cross-origin isolated. The guide sets it to `!window.crossOriginIsolated`, so the value is true when the page is not isolated.

```javascript
// Client View - use disableCORP for development without headers
ZoomMtg.init({
  disableCORP: !window.crossOriginIsolated,
  // ... other options
});
```